The `warn-sensitive-files` rule, an example in the hookify plugin of Anthropic's anthropics/claude-plugins-official repository, is configured through YAML frontmatter, the block of settings between `---` lines at the top of its markdown file. It sets four simple fields and a `conditions` list:

```yaml
---
name: warn-sensitive-files
enabled: true
event: file
action: warn
conditions:
  - field: file_path
    operator: regex_match
    pattern: \.env$|\.env\.|credentials|secrets
---
```

Everything written in markdown below the closing `---` is the message that hookify shows when the rule matches.